A platform engineer named Tomás is building a review panel for his team's coding agent. Each time approval is sought for a tool, the panel should name the tool and display its arguments.

His agent runs on the TypeScript version of the Claude Agent SDK, where a hook is a callback tied to a named event. The event he wants is `PermissionRequest`, and its input type is `PermissionRequestHookInput`:

```typescript
type PermissionRequestHookInput = BaseHookInput & {
  hook_event_name: "PermissionRequest";
  tool_name: string;
  tool_input: unknown;
  permission_suggestions?: PermissionUpdate[];
  mcp_server?: McpServerProvenance;
};
```

`tool_name` is always a string he can print. `tool_input` is always present too, but it is typed `unknown`, so he narrows it before reading any property. The other two fields are optional: `permission_suggestions` is an array of `PermissionUpdate`, and `mcp_server` is a `McpServerProvenance`. His panel draws those rows only when a value exists.